A DCF model submitted to the grader in a Claude Managed Agents (beta) session might be sent back for more work on the first pass and accepted against the rubric on the second. After the first pass the agent begins another iteration cycle, and after the second the session moves to `idle`. The `span.outcome_evaluation_end` events for those two passes show a `result` of `needs_revision` and `satisfied`, in that order.